A finance student preparing a stock pitch for a subscription business has shown that the company keeps adding buyers. Her professor asks whether those buyers are worth what it costs to win them, and whether they stay.

The report template in the initiating-coverage skill, part of the equity-research plugin in Anthropic's anthropics/financial-services repository, handles this under the heading Customer Economics. It names four metrics:

- LTV/CAC ratio, which compares a customer's lifetime value with the customer acquisition cost
- Net retention rate
- Churn rates
- Expansion rates

The first addresses the professor's question about cost, and the other three show whether customers leave, stay or spend more. In the template, Customer Economics closes the Customers & Distribution pages, following Customer Base and Go-to-Market Strategy. The student adds these four figures after her customer count.